One plugin in the financial services set for Cowork should be installed before the others, since the add-ons rely on the shared tools and data connectors that it provides. It carries every shared MCP (Model Context Protocol) connector for financial data providers, some of which may need a separate subscription or API key. It is also the plugin for 3-statement financials, leveraged buyout (LBO) models, discounted cash flow (DCF) models, and comparable company analyses. That core plugin is named financial analysis. AI-generated analysis should be reviewed by a qualified professional before it informs a decision.